A film teacher suspects that students who lean on an AI assistant will stop making editing decisions of their own, and he looks for usage data. Descript reported two numbers about Underlord, its Claude-powered editing agent. Agent users exported at an 8.6% higher rate than non-agent users, a figure also given rounded as 9%. They also made nearly 50% more edits per export. The Descript case study on claude.com reads these results as suggesting that Underlord deepens the creative process and does not replace it. Both figures are Descript's own comparison of people who used the agent with people who did not.